**`unknown_tag_key`**

`unknown_tag_key` is an error code that the Claude Admin API returns with status `400` in the project tags beta. It means that a name in the request's `tags` isn't one of your organization's tag keys, which are defined in claude.ai's settings. To fix it, list your tag keys and make each name in `tags` match a `key` exactly.